Marisol runs IT adoption for a logistics firm and wants a daily picture of how much each connector gets used by Office Agent, split by which Office product the activity happened in. She is building that view from the beta organization Analytics API on the Claude platform.

Two object types cover her need. `BetaAnalyticsConnectorOfficeMetrics` holds Office Agent activity metrics for a single connector on a given day, broken out by Office product. `BetaAnalyticsConnectorOfficeProductMetrics` holds the Office Agent activity metrics for one connector on one day within one Office product. For the overall breakdown of a connector's day, she reads the first type. When she needs the numbers for just one Office product, the second type describes them. Both are keyed to a connector, so they answer "which connector" questions and not "which person" questions.